`roles[]` is an optional array-of-strings query parameter on the Claude API's List Invites endpoint (`GET /v1/organizations/invites`). It keeps the invites whose `role` equals one of the supplied values. The parameter is repeatable, and several values are OR'ed together, so a match on any one is enough. Which values are accepted depends on the organization type. This query string, valid for a Console or API organization, returns invites for either role:

```
?roles[]=admin&roles[]=developer
```